Suppose `claude-opus-5-5` emits a call to an application's inventory-update tool, refuses the turn before any result exists, and a different model finishes the work. Running that update afterward would be a mistake. The request had Resumable Messages enabled (Claude API beta, header `resumption-2026-10-08`), so the `assistant` message now holds the resultless call ahead of a `fallback` block, which marks the change of model. The API skips every call in that position, and application code must leave each one unexecuted.